**Q: Building a language tutor on Claude's Messages API. A student comes back next week, new conversation. How does the tutor know which verbs they struggled with, and how much plumbing is that for me?**

Give Claude the memory tool. With this Messages API tool, Claude stores information in a directory of memory files and reads it back in later conversations, so notes about tricky verbs written this week can be read next week.

The plumbing can be small. The SDKs offer memory tool helpers, which handle both the memory tool's interface and the tool-use loop, the cycle of Claude calling a tool and getting its result back. What remains for your code is the storage that holds the memory files.